# Questions and answers: "Yes" versus "Yes (qualified)" for ZDR on the Claude API

**What do the two ratings mean?**
Anthropic rates Claude Messages API features for zero data retention (ZDR): Legacy ZDR and Enterprise Frontier Safeguards ZDR (EFS ZDR, in beta, rated for `api.anthropic.com` only). "Yes" means fully eligible. "Yes (qualified)" means prompts and Claude's outputs aren't stored, but a bounded technical artifact is kept briefly so that the feature can work.

**Which features are examples of a plain "Yes"?**
Citations, search results (`search_results`), data residency (`inference_geo`), `effort`, token counting (`/v1/messages/count_tokens`), fast mode (`speed: "fast"`) and mid-conversation `role: "system"` messages are all fully eligible, for HIPAA readiness as well as ZDR. The speed setting has no effect on ZDR, and mid-conversation system messages leave nothing stored server-side once the response completes. Under Legacy ZDR, a Covered Model (one that otherwise requires 30-day retention) is included only if the organization qualifies for it.

**What does cache diagnostics keep?**
A request with `diagnostics` leaves a short-lived fingerprint, made of cryptographic hashes and token-count estimates, for comparison against the next request.

**What do structured outputs keep?**
Only the JSON schema is kept, cached for up to 24 hours since last use. Tools with `strict: true` share the grammar pipeline and the same treatment.

**Does "qualified" predict the HIPAA rating?**
It doesn't. Cache diagnostics is not HIPAA eligible, even though prompt caching is. Structured outputs are HIPAA eligible, on the rule that JSON schema definitions contain no protected health information (PHI).

**Can EFS ZDR make structured outputs unavailable?**
It can in one combination. Under EFS ZDR, using a customer-managed key turns off structured outputs with Claude Fable and Claude Mythos models.